**Startup is blocked over the Consumer Terms. Where do I send the user?**

*Users of my TypeScript Agent SDK app hit a refusal about updated terms. Do they handle it in a terminal or a browser?*

The value of `startup_failure_reason`, the result field that says why Claude Code refused to start, tells you which. Two values concern the updated Consumer Terms, and both require Agent SDK v0.3.334 or later.

- `consumer_terms_review_in_terminal`: The signed-in user needs to run `claude` in a terminal to review the updated Consumer Terms.
- `consumer_terms_accept_on_web`: The signed-in user needs to accept the updated Consumer Terms at a claude.ai URL, which is in the result's `errors` array.

For the web case, show the user the URL from `errors`. For the terminal case, tell them to run `claude`.